A travel startup lets an agent research and assemble multi-city itineraries. The founder wants no single itinerary run to keep starting new work after about twenty-five dollars, and asks how to say so in Python.

Claude Managed Agents handles this with a session budget, a hard spend cap passed when the session (one stateful run of an agent) is created. With the Python SDK it goes in the `budget` argument of `client.beta.sessions.create`:

```python
session = client.beta.sessions.create(
    agent=AGENT_ID,
    environment_id=ENVIRONMENT_ID,
    budget={
        "type": "limit",
        "max_list_cost": {"amount": "2500", "currency": "USD"},
    },
)
```

`AGENT_ID` refers to an agent created beforehand, and `ENVIRONMENT_ID` to the template for its container. The budget's `type` is always `"limit"`. The amount is written in cents, so `"2500"` caps the session at $25.00, measured at public list rates. Once consumption reaches that figure, the platform issues no new model requests.